**Running Claude's tool calls yourself or letting the SDK do it**

Some applications want their own code to execute the tools that Claude requests, while others prefer the library to handle it. Both work in the Anthropic Python SDK with the same function decorated by `@beta_tool`. For automatic execution, use the tool runner at `client.beta.messages.tool_runner()`. To keep tool calling in your own hands, send the decorated function (here `get_weather`) straight to `client.beta.messages.create()`:

```python
message = client.beta.messages.create(
    model="claude-sonnet-5-6",
    max_tokens=1024,
    tools=[get_weather],
    messages=[{"role": "user", "content": "What is 2 + 2?"}],
)
```